**How is self-hosted Claude Managed Agents distributed, and who do I ask to get it?**

You receive it as a release archive, a `.tar.gz` file that you download and extract on your machine. To request access to the download, contact your Anthropic account team.

You may not need to ask if you belong to a Claude Console organization that already has access. In that case, sign in to the Claude Console at https://platform.claude.com and switch to that organization. Once you have the file, extract it and work from its `compose` directory, replacing `<archive>` with the archive's name without `.tar.gz`:

```bash
tar -xzf <archive>.tar.gz && cd <archive>/compose
```